Yusuf coaches youth football and uses Claude's Free plan. His activity summary says a large share of his month went to meal planning, which surprises him. He hopes that downloading his data will reveal exactly which conversations fed that number.

The summary is the Claude monthly recap, available on Free, Pro, Max, and Ultra plans. A Claude data export, made on the web or in Claude Desktop, includes saved recaps but leaves out the list of chats that a recap used, so it won't tell Yusuf which conversations went into this one. Claude generates the summary and topic breakdown from chats and from sessions and tasks in the cloud, and occasional inaccuracies can occur in the proportions or the narrative. If the meal-planning figure seems wrong, the thumbs feedback on the recap page is the way to flag it.